`default_headers` in the Claude API Python SDK v2 and `defaultHeaders` in the TypeScript SDK v1 let a client send an API key next to a gateway token. The token is the client's one credential, and the key is set by hand in `X-Api-Key`.

```python
client = Anthropic(auth_token=token, default_headers={"X-Api-Key": key})
```

```typescript
const client = new Anthropic({
  authToken,
  defaultHeaders: { "X-Api-Key": apiKey }
});
```

Have the gateway remove its `Authorization` header before forwarding, because the Claude API expects one credential for each request.